**How to Begin an Intuition Pumps Session**

The scientific-problem-selection skill in Anthropic's Bio-Research plugin includes a workflow built on "intuition pumps", which are systematic prompts for producing research ideas. These steps follow its opening phases.

1. **Set aside 5-10 minutes for Phase 1.** The skill directs Claude to gather context through discovery questions first.
2. **Describe your field and motivation.** Say whether you are most excited by building tools, discovering fundamental principles, solving practical problems, or understanding dynamic processes.
3. **List your strengths and constraints.** The constraints are your time horizon, your resources, and whether the project has to connect to existing work.
4. **Score your current idea twice.** Likelihood of success runs from 1 (very risky) to 5 (highly feasible). Potential impact runs from 1 (incremental) to 5 (transformative).
5. **Move to Phase 2.** The skill has Claude take you through the pumps that are relevant to your answers.

Two of those pumps show what Phase 2 asks.

Pump #1, "Make It Systematic", has you take any one-off perturbation or measurement and make it systematic. Mutating one enzyme becomes measuring kinetic parameters across an entire enzyme family. One CRISPR mutant becomes a genome-wide screen with transcriptomic readout. Imaging one condition becomes high-throughput imaging across thousands of conditions.

Pump #3, the "I Can't Imagine" Test, has you fill a blank: "I can't imagine a future in which we don't have ____, but it doesn't exist yet." The skill's sample answers are designing highly efficient enzymes the way other proteins are designed, delivering genome editing payloads to any cell type in vivo, 3D tomographic imaging of live cells at molecular resolution, and proteome-scale sequencing with the throughput of RNA-seq.